A handful of colleagues who want to work on one task with Claude in Slack do not need to set up a channel for it. They can use a group DM, meaning a direct message thread with several participants. Anthropic's Claude changelog announced this on October 2, 2026, under the title "Claude Tag now works in group DMs," and illustrated it with a group DM among Mila, Theo and Claude in which Theo asks @Claude for an offsite agenda and receives a draft.